**Two approvals for Claude, the usual rule for people**

Some teams want Claude Tag's pull requests held for two approvals while leaving pull requests from people as they are. GitHub's built-in two-review setting covers everyone, so this calls for something you write and maintain yourself, such as a GitHub Actions workflow. It passes when a person opened the pull request. It fails when the author is `claude[bot]` (on GitHub Enterprise Server, your own app's `<slug>[bot]` login) until two people approve. Mark it as a required status check in a branch protection rule or ruleset on every branch Claude targets, with stale-approval dismissal turned on.